On the backlog of a plant-identification app sits a ticket: "parse the header that says how long to wait, then sleep that long before calling again." A Go developer picks it up and starts sketching a timer.

For the SDK's own retries, the ticket can be closed without code. Between attempts at a Claude API request, the Anthropic Go SDK waits as long as the response's `retry-after` header says. When there is no such header to follow, it uses a short exponential backoff, meaning waits that grow from one attempt to the next.

This pacing applies to the automatic retries, which default to two after the first try. What the developer can set is the number of retries:

```go
client := anthropic.NewClient(
	option.WithMaxRetries(4), // default is 2
)
```